**Who remembers the conversation when calling Claude through the API**

A second API call to Claude, such as one made through Google Cloud's Vertex AI, does not come with a stored copy of the first exchange. Conversation history is not kept by Claude, whether or not tools are involved. For example, when a program sends back the result of a function that Claude asked it to run, the earlier messages have to accompany that result. Keeping and resending those turns is the developer's job, and it is known as managing the message history manually.